**Describing an action and running it**

A TypeScript template file for a one-click Action in the Claude Agent SDK email-agent demo has two jobs: describe the action with metadata and a parameter schema, and execute it. The description is exported as `export const config: ActionTemplate`. The execution logic is an async function that receives the parameters and an `ActionContext`, resolves to an `ActionResult`, and is exported as `handler`.

```typescript
import type { ActionTemplate, ActionContext, ActionResult } from "../types";

export async function handler(
  params: Record<string, any>,
  context: ActionContext
): Promise<ActionResult> {
  return {
    success: true,
    message: "Action completed successfully",
    data: { /* optional structured data */ }
  };
}
```